**I saw an announcement about Auto mode "client-side checks" going away. What are those, and when does it happen? We run Claude Desktop on 3P with Microsoft Foundry.**

"Client-side checks" means the built-in safety check in Claude Code, which runs Claude Desktop's sessions. In Auto mode, a safety check reviews Claude's actions and blocks risky ones, and the built-in check does that job when your model provider doesn't. "Server-side checks" in the same announcements means the provider's review.

The built-in safety check ends on February 16, 2027, at 10 AM Pacific Time (18:00 UTC). The date applies to all organizations, including those that use Microsoft Foundry.